**Q: What is the Tahoe Lead Removal Project, and why does Anthropic have a case study on it?**

The Tahoe Lead Removal Project is a small community group in North America that worked to get toxic lead cable out of Lake Tahoe. Anthropic profiles it as a Claude Enterprise customer, under the industry category "Beneficial Deployments." The group used Claude to analyze decades of technical documentation and regulatory requirements. According to the case study, that work demonstrated community readiness and convinced AT&T to remove six miles of toxic lead cable from the lake.